"Low balance" and "Depleted" are badges on the credit panel of the Claude for Government Analytics page, which is part of the Self-managed tiers view. Low balance appears as the balance runs low, and Depleted replaces it once no credits remain. The panel also reports upcoming expiry: when credits expire within 30 days, it shows how much expires next and the last day that amount can be used, in UTC.